After three hours of refining an emergency preparedness plan, Aisha notices that Claude Desktop has summarized the start of their discussion and is now working from that summary. She wonders whether something went wrong.

Nothing failed. In Claude Desktop on Claude for Government, when a conversation or task runs long, Claude condenses the earlier part into a summary to free up space, then continues from it. The app names this step compacting.

When it happens depends on the context window, the amount of conversation Claude can keep in view, measured in tokens (roughly words or word parts). A window of about one million tokens (1M) reaches compacting later than one of about 200,000 tokens (200K). For her next long plan, Aisha could start on a model offering 1M, knowing that longer conversations use more allowance until Claude compacts.